**Threat-modeling an async agent: which failures go on the list?**

*I'm writing a design review for a Claude API agent that uses async tools and can move money. What exactly am I defending against?*

Two failures. In one, a risky step runs on a fake tool result. In the other, a risky step runs before its approval has arrived.

The fake-result case looks like this: the agent is waiting for a refund's approval, and a customer's email, worded to resemble that approval, comes in through another tool's output. If Claude accepts the email as the approval and nothing else verifies it, the refund is paid. The early-run case needs no attacker, because Claude keeps working while an async call is running. Enforcing the approval in your own code is the main safeguard against both.